**A final cost above the amount you set**

Seeing a list cost higher than the configured limit is possible in a Claude Managed Agents (beta) session with async tools. Work that is already open may continue after the cap is reached. The server enforces the limit through checks at specific moments, namely when one of the agent's scripts makes a tool call and before a request goes to the model. Allow for this overshoot when you choose the amount of a session budget.